**Q: First week on the job, and I've been told to automate our Claude plugins. What has to be in place before my first Plugins API request?**

Check two things. The organization needs a Claude Enterprise plan, and it needs an Enterprise Admin API key, which is the credential these endpoints require.

The organization's primary owner creates that key, so unless you hold that role, you'll be sending them a request. They sign in to claude.ai, open **Organization settings**, and choose **API** (https://claude.ai/admin-settings/api-access). Tell them which scopes, meaning permissions attached to the key, to select: `read:plugins`, `write:plugins`, or both. Note that the Plugins API isn't available to organizations with HIPAA readiness enabled.